Results from Claude's Message Batches API may come back in a different order from the submitted requests, so position in the list is not a dependable way to pair them. The pairing is done with a field set on each request, `custom_id`. Choose descriptive values for it, such as `long-form-request`, and keep them unique within the batch; duplicates are one thing to check when a batch behaves unexpectedly.